Fixed asset depreciation, in the `journal-entry-prep` skill of Anthropic's finance plugin, means booking periodic depreciation expense for both tangible and intangible assets. The skill's typical entry debits depreciation/amortization expense, broken out by department or cost center. The offsetting credit goes to accumulated depreciation/amortization. The skill belongs to the Finance & Accounting plugin in the anthropics/knowledge-work-plugins repository.